UpdateMemory accepts `path`, `content`, or both, and so covers renaming and editing in Claude Managed Agents (beta). Its target is a memory, a text document in a memory store, chosen by the `mem_...` ID in the URL. The HTTP method is `POST`; it is neither `PATCH` nor `PUT`. This request replaces only the text:

```
POST /v1/memory_stores/{memory_store_id}/memories/{memory_id}

{"content": "Releases ship on Thursdays."}
```

Sending `path` alone renames the memory.